Finding a course that already exists is one need, and drafting the outline for a new one is another. A single plugin in the Claude marketplace addresses both: users can search through and browse their existing courses, and they can have a training outline created. Listing trainings and creating a training outline are the two key use cases named for this plugin, which is called Articulate and connects Claude to Articulate.